Planning prospecting, interpreting results a user shares and drafting outreach are the three kinds of help that one part of a Claude marketplace plugin instructs Claude to give users of LinkedIn Sales Navigator. The same part has Claude explain Sales Navigator from paraphrased notes, dated 2026-11-05, that the plugin's author took on its public help articles. This component is linkedin-sales-navigator, included in Sales Navigator Guide by Khalid Saidi, an independent plugin unaffiliated with LinkedIn.